Preparing namespaces for self-hosted Claude Managed Agents on Kubernetes involves labels and Secrets. The sandboxes' namespace `cma` and the server's namespace `cma-server` each get `restricted` enforcement at the `latest` version, shown here for `cma`:

```bash
kubectl label namespace cma pod-security.kubernetes.io/enforce=restricted pod-security.kubernetes.io/enforce-version=latest
```

The server's Secret values are written in a heredoc and piped to standard input, which `kubectl -n cma-server create secret generic <name>` reads through `--from-env-file=/dev/stdin`.